**The three parts of UpHome Control compared**

The UpHome Control plugin for Claude, which answers questions about property managed in UpHome Admin, ships with a connector, a skill and a command. Each has a different job.

| Component | Kind | What it does |
|---|---|---|
| Uphome Control | Connector | Connects to ai.up.homes |
| control | Skill | Explains how to answer UpHome questions with the connector, and how to connect it |
| /project-health | Command | Produces a weekly health report for one UpHome project |

A connector links Claude to an external service. Here the service is reached at ai.up.homes, and the connector's listed name is Uphome Control.

The skill supplies know-how for working with that link. Named "control", it gives Claude instructions on answering questions about UpHome projects, buildings, apartments, controllers, heating zones and meters by way of the UpHome Control connector. Part of it also deals with getting the connector connected in the first place.

The command has the narrowest scope of the three. Where the "control" skill spans six kinds of subject and many possible questions, /project-health has a single output: a health report for the week, limited to one UpHome project.

A question about the meters in an apartment falls under the subjects that the skill describes, and a request for a project's weekly status matches /project-health.